**"Technical Information" in Section 10 of Anthropic's Privacy Policy**

"Technical Information" is an item that Anthropic added to Section 10 (Legal Bases for Processing) of its Privacy Policy, and it includes device location. The addition was announced for September 28, 2025, with the effective date later moved to October 8, 2025. When a user chooses to share their location with Claude, Anthropic uses it to help pull relevant information for the query, such as restaurant recommendations for a particular city.